**Operator briefing: diagnosing failed span exports to an Anthropic telemetry destination**

When spans stop arriving at an OTLP/HTTP endpoint registered as an Anthropic telemetry destination, two parts of the `anthropic_telemetry_destination` Terraform data source carry diagnostic information: the error fields under `delivery_health.traces`, and the reason under `state.disabled`.

Start by deciding whether the recorded error is still current. `last_error` and `last_error_at` update as a pair and stay in place after later successes, so a non-null error does not prove an ongoing problem. When `last_success_at` is later than `last_error_at`, at least one delivery has gone through since the failure.

The message itself is a brief description. Examples include:

- `temporary DNS failure`
- `TLS failure`
- `timeout`
- `connection failure`
- `invalid address`
- `HTTP error (status 503)`
- `redirect (status 301)`

`invalid address` is ambiguous, since the same text is used for a hostname that doesn't exist and for an address that isn't publicly routable. Both possibilities need checking. No message will include the body of the endpoint's response, the value of a header, a network address or TLS details. For the likely cause behind each message, consult the OpenTelemetry export guide.

If the destination has been disabled, `state.disabled.reason` is the read-only record of whether a caller or the API did it. When the API was responsible, the record also says why. The nested options are `caller`, `invalid_address`, `redirect` and `sustained_failure`.